**Shortest correct way to show dollars?**

*Claude Enterprise Analytics API gives me `"41280.000000"`. Need a dollar figure, in Python. Just strip the zeros and add a `$`?*

That would overstate it a hundredfold. Amount fields are decimal strings denominated in cents, so this one is $412.80 USD. Parse the string as a decimal, then divide by 100:

```python
from decimal import Decimal

dollars = Decimal("41280.000000") / 100
print(f"${dollars:.2f}")  # $412.80
```

Pass the string straight to `Decimal` without going through `float` first. Binary floating-point parsing should be avoided for values that might exceed several million dollars, and using decimals throughout saves you from tracking which amounts could grow that large.